Two long-standing clients of a scheduling software company cancelled in the same month, and nobody in marketing saw it coming. Kwame, the marketing director, wants his team to play a part in keeping customers, working with the colleagues who look after accounts.

The Kowalah plugin, which the Claude marketplace lists for marketing team leaders, includes a skill named `churn-reduction`; churn is the loss of existing customers. Its description starts with the question "Which customers are at risk, and what do we do?" The skill helps run, improve or set up how a team keeps and grows customers, alongside customer success. That includes spotting the customers at risk of leaving and acting in time. Because Kwame's team has no such routine yet, the "set up" case applies to him, while a team with an existing routine could run or improve it.